A maintainer on Linux leaves an agent working in her repository and, in another terminal, tries to change a Git setting. `git config` answers "could not lock config file", though no other Git command is running. Her sandbox settings list `.git/config.lock` under `denyWrite`.

Anthropic Sandbox Runtime (srt) uses bubblewrap on Linux, and bubblewrap can only deny a path by mounting over it. For a `denyWrite` path that is absent under a writable directory, a mount point is created first: an empty, read-only file, or an empty directory for a missing intermediate component. It is visible on the host for as long as a sandbox is alive and is removed afterwards. Host tools see the path as existing, which matters for a lockfile, whose existence is its meaning.